**The new version of Claude projects on Team and Enterprise plans**

The new version of Claude projects is in beta on Team and Enterprise plans, and owners control whether it is turned on for their organization. A user who has it sees a Project coordinator switch after clicking "New project" in chat or Cowork. Existing projects on Team and Enterprise plans remain on the current version unless the person who created the project upgrades it.